`amazon-web-search___WebSearch` is the tool listed for AWS Web Search, a plugin in the Claude marketplace that gives Claude current, cited web results from an Amazon-operated index. It is the only entry under the Tools heading of the plugin's listing. The name has three underscores between its two parts:

```
amazon-web-search___WebSearch
```